Who runs the service, who sends the bill, and what controls access? For one way of running Claude agents, all three answers pointed to AWS as of December 1, 2026: operation and billing were handled by AWS, and access was decided by AWS IAM. That offering is Claude Managed Agents on Amazon Bedrock, which opened in beta on that date.